Output speed is a Claude API latency measure expressed in tokens per second and abbreviated OTPS. It describes how fast a response arrives during the stretch between its first token and its last token. Thinking tokens are included in the measure along with the rest of the output. The delay before the first token is a separate measure, time to first token.